What governs a production workspace on Claude Platform when nobody has configured a monthly spending cap or per-minute limits for it? The organization's limits do. Until custom values are chosen, the workspace's limits are equal to those of its organization. This is the rule for workspace limits, meaning the spend limit and rate limits of an individual workspace, whenever they are not set.